**Runbook: handling ID errors in a nightly Claude Tag reconciliation job**

The job compares our saved Slack channels and Bundle targets with the Claude Tag API (beta, Claude Enterprise organizations only), using cURL. A Bundle target names the channel or workspace that a Bundle is attached to. Work through these checks in order, and don't prune saved records until check 1 passes.

**Check 1: did every request return `404`?** Suspect the headers before the data. Leaving out `anthropic-beta: experimental-claude-tag-2026-10-21` makes all endpoints respond as though they didn't exist. Each cURL call also needs `x-api-key` and `anthropic-version: 2026-10-21`, and calls with a JSON body need `content-type: application/json`.

**Check 2: is it a `400` on an API-issued `id`?** The value isn't a valid identifier of its kind. Look for a value taken from the wrong column. For example, `{target_id}` expects an ID that starts with `btgt_`.

**Check 3: is it a `400` on Slack's own ID?** This covers query parameters and values under `slack` in a request body. Test the value for three faults:

- a wrong first letter, typically because a `slch_` or `slws_` ID was sent
- a character after the first letter that is neither a capital letter nor a digit
- a length above 32 characters

**Check 4: is it a `404` on a valid channel or workspace `id`?** Our organization has no channel or workspace with that ID. Flag the record for review.

**Check 5: is it a `404` on a valid `btgt_` ID?** There are three possible causes. The target belongs to a different Bundle than the one requested, someone detached it, or its channel or workspace isn't set up in Claude Tag anymore. Compare the saved Bundle ID first, since a mismatch there is our own error.